**Question: Someone pasted our Managed Agents `whsec_` value into a group chat. Do I have to throw away the webhook endpoint to get a different secret?**

No, rotation is supported. Open the Console and go to Manage -> Webhooks, the page where the endpoint was registered in the first place, and rotate the signing secret there. The Console is the only route, because Managed Agents has no endpoint-management API yet.

The signing secret is the key behind the HMAC signature on every delivery, so your receiver has to hold the current one. The beta SDK method `client.beta.webhooks.unwrap()` reads it from the `ANTHROPIC_WEBHOOK_SIGNING_KEY` environment variable. After rotating, put the new value in that variable wherever your handler runs.